**Q: Google's consent screen for the Claude sidebar asks about all my spreadsheets and about triggers. I don't use anything like that. Is this normal, and does allowing it in Slides only affect Slides?**

It can be normal. Beyond the two permissions that Claude for Google Workspace (beta) needs, Google may ask for permissions for two features even if you don't have them:

- Native Google charts in Slides: read, change and delete any spreadsheet you can open, and create new ones.
- Auto-open in Docs and Sheets: create triggers, which run code without you starting it.

Don't assume the grant stays in Slides. Treat a permission granted in one app as granted in all three: Docs, Sheets, and Slides.